**A crash on one tool from an older server**

Fatima's TypeScript Agent SDK app (v0.3.280 or later) throws when it reads `_meta` for one tool. Other tools have the field. The server's author insists that a UI link is declared, as `"ui/resourceUri": "https://example.com/widget"`, with no `ui` object.

`ui/resourceUri` is the older top-level spelling of `ui.resourceUri`. Claude Code passes it to the application only if it is a string that starts with `ui://` and is at most 4,096 characters. Otherwise Claude Code drops it, and this `https://` value fails the first condition. When no `ui` member and no `ui/resourceUri` string is left to send, the `tools` entry in `McpServerStatus` has no `_meta` at all.

The server needs to declare a `ui://` URI, and Fatima's code needs to treat the field as optional:

```typescript
const uri = tool._meta?.["ui/resourceUri"];
```

Claude Code also sends `_meta` only when the `init` system message's `capabilities` lists `mcp_tool_ui_meta_v1`.